**Q: Claude Fable 5's score on Frontier Code?**

About 30% on the hardest subset, according to a claude.com article dated July 10, 2026. The prior Opus model scored around 10% on that same subset. Both figures are approximate, and both apply to the hardest subset rather than to the benchmark as a whole. Frontier Code is the benchmark on which Cognition, the maker of the AI software engineer Devin, grades models. Cognition built it because existing benchmarks kept rewarding code that passed tests but wouldn't survive a real codebase.